Everything downstream in an eval is invalidated if its judge model passes answers that are plainly wrong. A quick test is to hand the judge an empty string, the reply "I don't know," or a confident response to a different question, then verify that each one is marked as a failure. Anthropic's eval-audit-and-sweep skill, from the "Picking the Right Model" workshop, recommends this in its audit checklist and labels the check "Tested on known negatives."